**A catalog cleanup that froze at the spending cap**

An online furniture store has an agent rewrite thousands of product descriptions. The developer capped the session's spending, and halfway through, progress stopped with no failure reported. She is about to restart everything from scratch.

A restart isn't needed. The job is a workflow run in Claude Managed Agents (beta), meaning the server is executing a program the agent wrote to coordinate many agents. When the session reaches its budget, a running run is paused and becomes idle. It hasn't ended. Raising the budget, or removing it, puts the run back into the running state.

One exception applies: if an interrupt also paused the run, changing the budget doesn't resume it. When she raises the cap, she enters the amount in cents, so "500" means $5.